**Code review: building batch requests in Python**

This change submits product names to Claude Sonnet 5.6 through the Message Batches API using the Python SDK.

```python
import anthropic
from anthropic.types.message_create_params import MessageCreateParamsNonStreaming
from anthropic.types.messages.batch_create_params import Request

client = anthropic.Anthropic()
products = ["Desk lamp / brass", "Desk lamp / steel"]

message_batch = client.messages.batches.create(
    requests=[
        Request(
            custom_id=name,
            params=MessageCreateParamsNonStreaming(
                model="claude-sonnet-5-6",
                max_tokens=1024,
                messages=[{"role": "user", "content": f"Describe: {name}"}],
            ),
        )
        for name in products
    ]
)
```

**The structure is right.** The two imports come from the correct modules, and each `Request` pairs a `custom_id` with `params` built by `MessageCreateParamsNonStreaming`.

**The identifiers need to change.** A `custom_id` must match `^[a-zA-Z0-9_-]{1,64}$`, which allows only alphanumeric characters, hyphens and underscores, with a length from 1 to 64. These names contain spaces and slashes. The IDs must also be unique, and raw product names might repeat. Looping with `enumerate(products)` and using `f"product-{i}"` satisfies both rules.

**Please add a trial run.** Validation of `params` happens asynchronously, and the errors come back only once the entire batch has finished processing. Sending one request of this shape to the Messages API first would reveal a mistake before the full list is submitted.

**A note on logging.** If you print the response, expect `request_counts` to show `processing` at 2 for these two products, with `succeeded`, `errored`, `canceled` and `expired` at 0.

**Cost check.** Claude Sonnet 5.6 is billed in batches at $1 per million input tokens and $5 per million output tokens.